**When prompt caching starts to pay off**

The speed gain from prompt caching in the Claude API arrives only after a cache entry exists. An earlier request must have stored the content. A later request then sends that content unchanged, marked with the same `"cache_control": {"type": "ephemeral"}`, and the stored tokens are read rather than processed a second time. A request served this way is called a cache hit.